**OIDC authentication for cloud providers in the Claude Code base action**

OIDC (OpenID Connect) is the authentication method for two of the three providers supported by the base action in anthropics/claude-code-action, the GitHub Action that runs Claude Code in workflows. For Google Vertex AI, OIDC applies when the workflow sets `use_vertex: true`. For AWS Bedrock, it applies when the workflow sets `use_bedrock: true`. The remaining provider, the Anthropic API, is the default and takes an API key through `anthropic_api_key` instead.